**One of our tools has no official Claude connector, and we have a weekly chore that none of the Small Business plugin's skills cover. Are we stuck with what's built in?**

Not at all, because the Small Business plugin includes two skills for extending it. `build-connector` connects Claude to a tool that doesn't have an official connector yet, and it uses the Claude connector directory and Zapier to do so. `build-agent` handles the chore: it turns a task you keep doing by hand into a skill, a set of instructions Claude follows, which you can then run by name or on a schedule. Use `build-connector` for the missing tool and `build-agent` for the repeated task.